**Worked example: a household that isn't found in the first CRM**

This sequence follows the instructions of the `pre-meeting` skill in Anthropic's Claude for Financial Advisors plugin. An advisor has two CRMs connected, Wealthbox and Redtail, so either could supply the household's CRM context.

**The request.** The advisor types "prep for the Hendersons, quarterly." The phrase "prep for [client]" is one of the skill's triggers, as are "/pre-meeting" and "client meeting tomorrow". Because the advisor named a household, the skill has Claude keep the household as the subject and not narrow it to one account.

**The first search.** Overlapping systems fall under the Ask-Once, Then Route Convention: identify the household in one system, ask once which system is the book of record, then read only from the system named. Claude is to search one CRM, here Wealthbox. Reads for data that only one system holds go out as usual.

**The empty result.** Wealthbox returns nothing. The skill forbids checking Redtail next, because which system holds the household is the advisor's to say. The question is due as soon as the first search returns, whether with a match, several candidates, nothing or an unreadable error. The skill's sample wording is: "I couldn't find the Hendersons in Wealthbox — is Redtail their book of record, or do they go by another name?"

**The answer.** The advisor says Redtail. Before reading from it, Claude is to open its reply by offering a way to save the choice. The advisor pastes this template, filled in, into Settings → General → Instructions for Claude:

"For the [household] household, treat [system] as the book of record for [data type]. Don't ask me to choose again for this household."

Claude can't write those settings, so the skill tells it never to offer to save the line itself.